# Troubleshooting scheduled tasks in the unified Claude experience (Team plans)

These entries cover organizations with Chat and Cowork unified turned on. Settings are in Organization settings > Capabilities unless noted.

**A scheduled task is waiting, or finished without using a tool.**
Check whether the tool is set to Always ask, previously named Needs approval. Scheduled tasks in the cloud may wait for approval or complete without such tools. Scheduled tasks on a member's computer act the same way after Claude Desktop is updated, except for Claude Code routines.

**A scheduled task used a tool that makes changes, although Allow "Always allow" for connector tools is off.**
That setting doesn't cover scheduled tasks, nor tasks on a member's computer in Automatically approve mode. Elsewhere it stops users from choosing "Always allow" for connector tools that can make changes, so Claude asks every time. Read-only tools are unaffected, and Claude might still edit a doc in Claude Docs without asking. To restrict a tool in scheduled tasks in the cloud, set it to Always ask or Blocked in Organization settings > Connectors.

**Remote scheduled tasks don't run at all.**
The Scheduled tasks setting may be off, which disables scheduled tasks that run remotely.

**An approval option is unavailable.**
With Allow "Skip all approvals" mode off, users can't select "Skip all approvals" for scheduled tasks or the built-in browser. With Allow "Automatically approve" mode off, "Automatically approve" is absent from the mode selector.

**A scheduled task can't use the member's linked computer.**
Look at Computer access. When it is off, web, mobile, and scheduled tasks can't use a linked computer. A separate setting, Require trusted devices, makes users verify each new device before it can connect remotely to Claude on their computer.